**`permission_policy: "always_allow"` (TypeScript Agent SDK)**

`always_allow` is one of three values that the `McpServerToolPolicy` type accepts for `permission_policy`, but an in-process MCP server ignores it. Setting it on a tool built with `tool()` and `createSdkMcpServer()` does not pre-approve anything. To pre-approve the tool, list it in the `allowedTools` option instead:

```typescript
allowedTools: ["mcp__records__*"]
```

This wildcard covers every tool on a server named `records`. The policy list itself requires Agent SDK v0.3.301 or later and Claude Code v2.1.301 or later.